**Verification fails after switching to a new signing key**

If login to the official MCP (Model Context Protocol) Registry, which is in preview, starts failing after a new key pair and TXT record were set up, check the domain apex for an older `v=MCPv1` record. A leftover record gets tried ahead of the new one, and verification then fails. Deleting the old TXT record from the apex is a required part of rotating keys for DNS authentication.